**Choosing how your code authenticates to the Claude API**

Each call to the Claude API includes a credential that identifies the caller, who may be a person or a service account in an organization. Accounts and organizations in the Claude Console (`platform.claude.com`) have four methods for calling Claude, and the deciding question is where the code will run.

| Where the code runs | Method | Reach |
| --- | --- | --- |
| Your own computer, while you work | CLI sign-in with the `ant` CLI | One workspace, acting as you |
| CI, or a server or cluster that has an identity provider | Workload Identity Federation | One workspace, acting as a service account |
| An iOS or macOS app | App Attest | Messages and token counting, in one workspace |
| A server lacking an identity provider, or a tool that asks for a key | Developer API key | One workspace or several |

A service account is a named identity that belongs to the organization and isn't a person. An identity provider is a service that gives a workload a signed token saying what that workload is.

For a server, check for an identity provider first. If the server has one, Workload Identity Federation fits. If it has none, use a Developer API key.

The first three methods share one property: the code receives a short-lived access token that is tied to a single workspace. You never create, copy or rotate a key with them. The Developer API key is the one method in the table that can span several workspaces, and it is also the answer whenever a tool has a field that asks for a key.